# How to Add Zoom Contact Center Chat to an Android App

These steps follow the Kotlin chat pattern from the Android Contact Center examples in the partner-built Zoom plugin (GitHub repository anthropics/knowledge-work-plugins).

1. Get the chat service by calling `ZoomCCInterface.getZoomCCChatService()`.
2. Initialize it with a `ZoomCCItem`, the value that carries the chat `entryId`, the SDK type and the server type.
3. Attach a `ZoomCCChatListener` through `service.addListener(...)`.
4. Call `service.login()`.
5. Call `service.fetchUI()` as the last step.

```kotlin
val service = ZoomCCInterface.getZoomCCChatService()
service.init(
    ZoomCCItem(
        entryId = chatEntryId,
        sdkType = ZoomCCIInterfaceType.CHAT,
        serverType = CCServerType.CCServerWWW
    )
)
service.addListener(object : ZoomCCChatListener {
    override fun unreadMsgCountChanged(count: Int) {}
    override fun onClientEvent(event: ClientEvent) {}
    override fun onEngagementEnd(engagementId: String) {}
    override fun onEngagementStart(engagementId: String) {}
    override fun onLoginStatus(status: IMStatus?) {}
    override fun onError(error: Int, detail: Long, description: String) {}
})
service.login()
service.fetchUI()
```

In this order the listener is registered before `login()` runs. The example overrides six callbacks and leaves every body empty. Both engagement callbacks, `onEngagementStart` and `onEngagementEnd`, receive an `engagementId` of type `String`. The `onLoginStatus` callback takes a nullable `IMStatus?`, and `onError` takes three arguments: an `Int` named `error`, a `Long` named `detail` and a `String` named `description`. The remaining two are `unreadMsgCountChanged`, with an `Int` count, and `onClientEvent`, with a `ClientEvent`.

Finish by releasing the service. The plugin's cleanup pattern does this in `onDestroy()`, where it calls `ZoomCCInterface.releaseZoomCCService(...)` once for each identifier used at initialization and calls `super.onDestroy()` afterward. The version below also covers the identifiers from the plugin's video and scheduled callback examples.

```kotlin
override fun onDestroy() {
    ZoomCCInterface.releaseZoomCCService(chatEntryId)
    ZoomCCInterface.releaseZoomCCService(videoEntryId)
    ZoomCCInterface.releaseZoomCCService(callbackApiKey)
    super.onDestroy()
}
```